To keep a Miro table of her team's projects current, Miro's Betty Woods relies on an automation that starts on schedule each Friday morning. It gathers context from a week of Slack DMs, emails, calendar entries and chat sessions, then proposes changes to the table. Updates reach the board after she has looked over those proposals for a few minutes. The automation is a scheduled task in Claude Cowork, a product that Woods said has a direct integration with Miro.